**Must I fetch a Claude Tag domain entry and send the whole object back just to adjust one thing?**

No. An update in the Claude Tag API (beta, Claude Enterprise organizations only) can carry only the fields you're changing. A domain entry is a Bundle's rule that allows or blocks Claude's requests to certain hosts, and its `match` fields define which requests it covers. Send `match.methods` alone, for example, and the hosts and ports keep their stored values. The entry also keeps its `apr_` ID. The key needs the `write:claude_tag` scope.

Two cases need more care. A list that you send replaces the stored list, so it has to contain every value you want. Switching an entry between allow and block requires more fields.